**`builtinBrowserAllowedDomains` with the `block` policy: an example**

`builtinBrowserAllowedDomains` names the sites Claude may open in the built-in browser of Claude Desktop on third-party (3P) when `builtinBrowserDefaultDomainPolicy` is `block`. This configuration turns the browser on and limits Claude to a documentation site and a wiki:

```json
{
  "builtinBrowserEnabled": true,
  "builtinBrowserDefaultDomainPolicy": "block",
  "builtinBrowserAllowedDomains": ["docs.example.com", "wiki.example.com", "*.wiki.example.com"]
}
```

The wiki has two entries because the `*.` wildcard covers subdomains but not the bare domain. A bootstrap server and the Linux managed file are the two places that use this JSON form.